Claude Opus 5.6 costs the same per token as Claude Opus 5.5 on the Claude API: $4.00 USD for a million input tokens and $20.00 USD for a million output tokens. Because the rates match, Anthropic advises using a Claude Opus 5.5 cost estimate, such as its legal summarization figures, as a guide for Claude Opus 5.6. The match covers prices only. Token counts can differ between the two models, so the totals may not be identical.